**Since the MCP tunnel in Claude Enterprise is private anyway, I figured I could route to our unauthenticated MCP server. Is that fine?**

No. A route, which maps a name to an internal host and port, should point only at an MCP server that requires OAuth. The single other allowed target is that server's OAuth authorization server, and only when sign-in needs it.

Two situations call for giving the authorization server its own route. One is that it sits inside your network. The other is that it has a source-IP allowlist that blocks Anthropic. In either case the route supports OAuth sign-in through the tunnel. So make your MCP server require OAuth before you add its route, then check where the authorization server lives and whether its allowlist blocks Anthropic.